Members of a home-renovation community upload two kinds of material when they ask for advice: snapshots of a wall or floor, and product brochures saved as PDF. The developer has started building separate preprocessing steps to turn both into plain text for Claude.

The Claude API takes images and PDFs as input, so both uploads can go to the model. Each input type has limits that the upload form should respect.

For the snapshots, the Vision page gives the supported image formats, the size limits, resolution and token cost, and code examples: `https://platform.claude.com/docs/en/build-with-claude/vision.md`. For the brochures, the PDF Support page gives the PDF handling capabilities, limits and examples: `https://platform.claude.com/docs/en/build-with-claude/pdf-support.md`.

The developer reads the two sets of limits separately and writes one validation rule for photos and another for brochures.